Grace deployed a report-writing agent on the Claude Agent SDK, saw it finish without complaint, and marked the monitoring setup as done. A week later her dashboards were still blank, because the collector address had a typo in it.

A clean run proves nothing about OpenTelemetry export. By default, the application sees no error when the OTLP (OpenTelemetry Protocol) endpoint is unreachable or rejects the data. The agent still runs, and the Claude Code CLI, which the SDK launches as a child process, discards the telemetry.

The way to confirm export is on the receiving side. After a task completes, Grace checks the collector's logs for incoming spans, metrics, and log events. If they are missing, setting `CLAUDE_CODE_OTEL_DIAG_STDERR=1` alongside the exporter variables lets her see the exporter errors through the SDK's `stderr` callback (Python) or `stderr` option (TypeScript).